**Q: Dream says `running`. Token numbers differ on every poll. Expected?**

Yes. In the Claude Dreams API (beta), `running` means the dream, an asynchronous job that reorganizes a memory store using past sessions, is reading its inputs and writing its result. The token counts in `usage` update while the dream has this status, so two polls can return different numbers.

Treat those counts as interim figures. They stop changing once `status` reaches `completed` or `failed`. The `outputs` array can also still be empty for a short time after a dream starts `running`. To follow what the dream reads and writes, stream the events of the session named in its `session_id` field.